The Firecrawl plugin for Claude Code covers four web tasks: scraping single pages, crawling entire sites, mapping site structures and searching the web. Its marketplace listing says that three supporting features are built into all of these tasks, namely automatic JavaScript rendering, anti-bot handling and proxy rotation.